Checking the status of one member's request for a higher spend limit takes only the request's ID, such as `slir_01AbCdEfGhIjKlMnOpQrSt`. Claude Enterprise organizations, the only ones with access to the Spend Limits API, read a single request from `GET /v1/organizations/spend_limit_increase_requests/{id}`. An Enterprise Admin API key holding `read:spend_limits` authorizes it. Python code reaches the endpoint through the beta `increase_requests.retrieve` method:

```python
client = anthropic.Anthropic()

request = client.beta.organization.spend_limits.increase_requests.retrieve(
    "slir_01AbCdEfGhIjKlMnOpQrSt"
)
print(request.status)
```